**Questions and answers about TRY's use of Claude Enterprise**

*Which companies belong to TRY?*
The portfolio of TRY, a Norwegian advertising and marketing group, takes in TRY Reklame, TRY Råd, TRY Opt, TRY Dig, TRY Design, TRY Studio and more, according to Anthropic's case study of the group.

*Does an advertising group use Claude for technical work?*
TRY does. Its digital and technical applications include debugging and optimizing code, creating technical documentation, UX (user experience) writing and digital content, and data analysis and visualization narratives.

*How does Claude support TRY's internal knowledge?*
TRY uses it to create internal knowledge libraries, develop training material, document and improve processes, and synthesize and share research.

*What set Claude apart from competitors for TRY?*
The case study points to Anthropic's collaborative approach to implementation and ongoing support. TRY saw potential for a strategic partnership that matched its entrepreneurial culture and its focus on quality over quantity.

*What did TRY envision next?*
When the case study was written, TRY envisioned three developments. These were deeper integration of Claude with other tools and platforms, custom AI agents built for specialized workflows, and exploration of multimodal applications, meaning ones that involve text, image and potentially audio.

*What was TRY building for clients and staff?*
For clients, TRY was creating new AI-powered service offerings and developing educational resources to help them navigate AI implementation themselves. For staff, it was continuing to expand AI literacy programs across all teams and developing specialized AI expertise in creative, strategic and technical areas.